`fallbacks: [{ model: "claude-opus-4-8" }]` names `claude-opus-4-8` as the model that rescues a request after `claude-fable-5-2` (Claude Fable 5.2) declines it on policy grounds. The parameter is a Claude API beta, so the TypeScript SDK call goes through the beta namespace with a matching `betas` value:

```typescript
const response = await client.beta.messages.create({
  model: "claude-fable-5-2",
  max_tokens: 16000,
  betas: ["server-side-fallback-2026-07-01"],
  fallbacks: [{ model: "claude-opus-4-8" }],
  messages: [{ role: "user", content: "Review this deployment script." }],
});
```

Sending `fallbacks` through the Batches API does not work, because that API rejects it.